The default model in Claude Desktop, when used with a Claude API key or Console sign-in, changed in v18.57950.1 (2026-12-08), among the changes listed for third-party (3P) deployments. It came to match Claude Code in the terminal instead of being the newest model. A model that the person had picked was unchanged, and so was an administrator's model list.